To collect the full text of a PDF in JavaScript, one approach is to open the document, visit every page starting from page 1, and join the strings of each page's text items with spaces. Anthropic's anthropics/skills repository demonstrates this in the pdf skill's REFERENCE.md with pdfjs-dist (PDF.js). The document comes from awaiting the `.promise` of `pdfjsLib.getDocument('document.pdf')`, the loop ends at `pdf.numPages`, and the strings are the `item.str` values returned by `page.getTextContent()`.

```javascript
const pdf = await pdfjsLib.getDocument('document.pdf').promise;
let fullText = '';
for (let i = 1; i <= pdf.numPages; i++) {
    const page = await pdf.getPage(i);
    const textContent = await page.getTextContent();
    const pageText = textContent.items.map(item => item.str).join(' ');
    fullText += `\n--- Page ${i} ---\n${pageText}`;
}
```